Rosa leads a build-tools team and wants her Claude Code plugin to show information on screen while people work. So far her automation has been external shell scripts. She would prefer to write JavaScript that runs inside Claude Code and draws in its interface.

What she is describing is a mod. A hook is an action Claude Code runs automatically at a point in its lifecycle, and a plugin can write its hooks as JavaScript functions that run inside Claude Code and can draw in its interface. To set this up, Rosa lists a module file under a `modules` key in `hooks/hooks.json`. That is the same file at the plugin root that holds ordinary hooks under its `"hooks"` key. A plugin that has such a module is called a mod.

After adding it, she runs `/reload-plugins` in a running session or starts a new session to load it.